**Testing and debugging code that builds Claude requests in Ruby**

Request-building code is easier to check when the request is an object you can hold before sending. The Anthropic Ruby SDK allows that with `Anthropic::MessageCreateParams`:

```ruby
def greeting_params
  Anthropic::MessageCreateParams.new(
    max_tokens: 1024,
    messages: [Anthropic::MessageParam.new(role: "user", content: "Hello, Claude")],
    model: Anthropic::Model::CLAUDE_OPUS_5_6
  )
end

anthropic = Anthropic::Client.new
params = greeting_params
message = anthropic.messages.create(**params)
```

Splatting the params object with `**` is one of three equivalent ways to call `anthropic.messages.create`. You can also pass keyword arguments whose messages are typesafe `Anthropic::MessageParam` objects, or plain hashes like `{role: "user", content: "Hello, Claude"}`. Hashes work, though they give up type safety.

Both `params` and `message` descend from `Anthropic::Internal::Type::BaseModel`, the shared parent of all parameter and response objects. Three of its conveniences matter in tests.

First, equality is structural. The `==` operator looks at values, so an assertion can compare a built object with an expected one. The same rule covers responses: if two API calls return the same values, their response objects are equal.

Second, objects convert and display easily. Call `#to_h` or `#deep_to_h` for a hash, and `#to_json` or `#to_yaml` for text. Instances pretty-print, and so do the classes, which helps when an assertion fails.

Third, fields can be pulled out in two ways:

```ruby
message => {content: content}        # destructures a known field
message[:my_undocumented_property]   # reads any field, known or not
```

Pattern matching handles the fields the SDK knows. For a property it doesn't know about, use the bracket syntax, which gives access to all fields.